The Claude Cookbook's September 2025 Claude Agent SDK recipes each address a different goal. For autonomous research with WebSearch, built on the Claude Code SDK, the recipe is "The one-liner research agent." A multi-agent system that uses subagents, hooks, output styles, and plan mode is the topic of "The chief of staff agent." To link an agent to external systems through MCP (Model Context Protocol) servers, with GitHub monitoring and CI workflows as the use, a developer would follow "The observability agent."